# Worked Example: Planning Claude API Access for a Mixed Fleet

A platform team has four groups of workloads that need the Claude API. It plans to use Anthropic's Workload Identity Federation (WIF), and first confirms that an engineer may create service accounts, federation issuers, and federation rules in the organization's Claude Console.

**Groups 1 and 2: virtual machines and bare-metal hosts running SPIRE Agent.** SPIRE is the reference implementation of the SPIFFE workload identity standard, and its federation path covers both kinds of host, as it does Kubernetes pods. The team already runs the SPIRE OIDC Discovery Provider. This standalone helper publishes `/.well-known/openid-configuration` and a JWKS (JSON Web Key Set) endpoint with the trust domain's JWT signing keys. Three SPIRE tasks remain: match `jwt_issuer` to the discovery URL, add a registration entry for each calling workload, and let each one fetch a JWT-SVID, SPIFFE's signed JWT, with the Anthropic audience.

One summarizer workload has the SPIFFE ID `spiffe://prod.example.com/summarizer`, following the stable form `spiffe://<trust-domain>/<path>`. SPIRE's Workload API issues its JWT-SVID on demand, with that ID in `sub` and the caller's requested audience in `aud`.

**Group 3: services under a commercial SPIFFE product.** The team sets up the discovery endpoint and JWT-SVID retrieval from the vendor's documentation, then verifies that `iss` and `iat` are populated. Because `sub` and `aud` work the same across implementations, the Anthropic configuration, token use, and rule scoping match the SPIRE steps.

**Group 4: a Kubernetes cluster with no SPIRE.** The team uses WIF with Kubernetes, which authenticates with the cluster's native projected service-account tokens.